A solo developer behind a bedtime-story app has copied his AWS account's issuer address and now wants a guided, point-and-click way to finish linking his Lambda function to Claude, with no API scripting.

The Claude Console has a wizard for Workload Identity Federation, the feature that lets an AWS workload exchange an AWS-signed OIDC token for access to the Claude API. To start it:

1. Go to the **Workload identity** page at `platform.claude.com/keys/workload-identity`.
2. Click **Connect workload**.
3. Select the **AWS** tile.

The wizard walks through registering the issuer (the account's STS issuer URL), creating a service account, and creating a federation rule that maps the function's IAM role to that service account. It creates these resources for him. He needs permission to create all three in the Claude Console for his Anthropic organization.